**Base images without Node.js and Claude Code**

A base image that lacks Node.js can still be used for a dev container (development container) with Claude Code, since the Claude Code Dev Container Feature supplies Node.js in that case. Should that automatic step fail, place the following entry in the `features` block of `devcontainer.json` so that it comes before the Claude Code feature, then rebuild the container.

```json
"ghcr.io/devcontainers/features/node:1": {}
```

You can recognize this failure by the text the build stops with: `Failed to install Node.js and npm`.